`COMPOSE_PROJECT_NAME` must be exported before deleting data from a self-hosted Claude Managed Agents Docker Compose stack that was given its own project name. The same name also replaces `cma-server` after `project=` in the volume filter. For a project called `my-stack`, the deletion looks like this:

```bash
export COMPOSE_PROJECT_NAME=my-stack
docker compose down --remove-orphans -v
docker volume rm $(docker volume ls -q --filter label=cma-server.project=my-stack)
```

Skipping these changes can erase data that belongs to a different stack.